Halfway through a long conversation with a home-renovation planner, the user moves from paint colours to a tricky budget and scheduling question. The developer's workaround is to open a second conversation with different settings and paste the history across.

Per-message `effort` addresses this: a system message carries an `output_config` that sets effort partway through the conversation. On Claude Models on Google Cloud (Anthropic managed) it is in beta; the beta name is `mid-conversation-output-config-2026-07-01`.

The supported models on this platform are Claude Fable 5.2, Claude Mythos 5.2, Claude Fable 5.1, Claude Mythos 5.1, Claude Opus 5.6, Claude Opus 5.5, Claude Opus 5, Claude Sonnet 5.6, Claude Sonnet 5.5 and Claude Haiku 5.5. The last two need thinking on: Claude Sonnet 5.5 returns a 400 with `between_tools`, and Claude Haiku 5.5 returns a 400 with `disabled`.